**Archive Service Account (Claude API)**

Archive Service Account is the Claude API endpoint that archives a service account, a named non-human identity within the caller's organization. It is called with the POST method:

```
POST /v1/organizations/service_accounts/{service_account_id}/archive
```

Its one path parameter, `service_account_id`, is a string holding the ID of the service account to archive. The caller needs an OAuth access token with the `org:admin` scope, since Admin API keys are not accepted, and the request fails with HTTP 400 while a live federation rule still targets the account.